After a successful pilot, Oskar, a backend developer at a travel booking firm, finds that the instructions he wrote for the model need to hold up across many features and many users, and he is unsure how other teams manage that. Prompting, meaning the writing of instructions given to a model, is one topic of Anthropic's on-demand webinar "Building Products on Claude Opus 4.6 — A Customer Success Story with Shortcut and Hex." Under the heading "Prompting in production," it offers two things. The first is Anthropic's practical prompting guide for Claude Opus 4.6, intended to help people get started. The second is an account from the Shortcut and Hex teams of how each thinks about prompting strategy at scale.